Kwame is migrating a research lab's folder of experiment notes into a Claude API memory store (beta). His script produces locations like `notes/../assays//Run1.md`, copied straight from the file system.

Those values break the rules for a memory path, the location of a text document inside a memory store. A path begins with `/` and contains from 1 to 20 segments, the pieces between slashes. An empty segment, as in `//`, is not allowed, and neither is a segment that is `.` or `..`. The path must match the pattern `^(/[^/ ]+)+$` and be at least 2 characters long, so `/` alone does not qualify.

Kwame rewrites the example as `/assays/Run1.md` before sending it in the `path` parameter of Update a Memory. He also settles on one capitalization, because paths are case-sensitive: `/assays/Run1.md` and `/assays/run1.md` are not the same path.